An escape-room company's hint generator signs in to the Claude API without a stored key. Its developer tries an expired JWT, then a JWT with the wrong subject, and gets the same reply both times. She suspects a proxy is overwriting the real error.

The replies match by design. In Workload Identity Federation, where `POST /v1/oauth/token` trades an identity provider's JWT (the assertion) for an Anthropic token under a federation rule, every assertion denial returns status `401`, error `authentication_error` and the fixed message `Authentication failed`. If the error varied with the check that failed, a caller could probe how the rule is configured.

Code therefore cannot tell denials apart by their message. To see which check each test failed, she opens the authentication history in the Claude Console at `https://platform.claude.com/keys/workload-identity?tab=history`, which records the deny reason.